**Does an approval guarantee the page is still the one I saw?**

*When a person says yes in my `confirm` callback, I figured the browser action runs against exactly the page they reviewed. Is that safe to assume with Claude's browser toolset?*

No. In the browser toolset of Anthropic's Python and TypeScript SDKs (beta), `confirm` is the callable that approves or refuses a call before it runs. Its approval relates to the page as it appeared in the most recent state report, the latest account of the browser's state. Between that report and the moment the call executes, the page may change.

So read a yes as a decision about the last reported page. An approved `javascript_exec` or `file_upload` call can end up running on a page that differs from what the person was shown.